A product manager asks a quick question in a standalone chat, and Claude mentions a launch date that he only discussed inside his "Spring release" project. He wonders whether something is broken.

This is the default in Claude Desktop on third-party (3P), version 20.10192.0 or later. A project shares memory, the notes that Claude saves, with the user's chats and tasks outside the project, scheduled tasks included. Claude can read the project's memory while it works outside the project, and can read the user's memory while it works inside. In both directions Claude only reads the notes and doesn't change them, so his standalone chat can't rewrite the project's launch note.

There are two exceptions. In a project chat, and in a project's Chat conversations in Claude for Government, Claude reads only the project's memory.